An AWS-based travel startup restricts Claude Code to Amazon Bedrock. One engineer, Ines, configures her session to run Bedrock's Mantle endpoint alongside the Invoke API, and it is refused even though Bedrock is on the approved list.

The managed setting `allowedProviders` (Claude Code v2.1.285 or later) treats these as two providers: `"bedrock"` is Amazon Bedrock, and `"mantle"` is the Amazon Bedrock Mantle endpoint. A session that runs Mantle alongside the Invoke API uses both, so the list must name them together. Her administrator updates the managed settings:

```json
{
  "allowedProviders": ["bedrock", "mantle"]
}
```

With only one of the two listed, such a session touches an unlisted provider, and Claude Code refuses unlisted providers at startup, at login and when the session next contacts the API. If both the machine and server-managed settings deliver a list, each needs both entries.